**Q: Both tiers of Key Vault store keys, so does Standard versus Premium change anything for Claude's encryption key?**

Yes, the vault's SKU determines which key types you can use for a Claude customer-managed encryption key (CMEK) in Azure Key Vault:

| Key type | `--kty` value | Size | Vault SKU |
| --- | --- | --- | --- |
| AES, hardware-protected | `oct-HSM` | 256-bit | Premium |
| RSA, hardware-protected | `RSA-HSM` | 3072-bit or larger | Premium |
| RSA, software-protected | `RSA` | 3072-bit or larger | Standard or Premium |

A vault whose SKU is `"standard"` supports software-protected RSA only. A `"premium"` vault supports all three types, including the 256-bit AES key that Anthropic strongly recommends for new keys.